**Q: We already manage which Claude Code plugins our developers use. Am I right that those controls cover mods as well?**

Yes. Mods in Claude Code ship inside plugins, and Anthropic states that your existing plugin controls apply to them for that reason. A mod is a small TypeScript function that changes Claude Code's behavior by hooking into actions such as a tool call or a permission request, and the plugin is the package that delivers it. Whatever controls you already have over Claude Code plugins therefore extend to the mods those plugins contain. Mods still run without a sandbox, so Anthropic's advice is to install them only from trusted sources.